**Pulling the readable text out of Pinecone matches**

Aisha, a student building her first shopping assistant, prints a Pinecone query result and sees a nest of ids, scores and metadata. She has been copying product text out by hand to paste into a prompt for Claude.

A short loop replaces the copying. It comes from the Claude Cookbook's Pinecone tutorial on retrieval-augmented generation (RAG, answering from retrieved documents), published February 18, 2024 and written in Python for claude-2.1. For every keyword search, it walks through `search_results.matches` and takes the description stored in each match's metadata:

```python
results_list = []  # created once, before the keyword loop

for search_result in search_results.matches:
    results_list.append(search_result["metadata"]["description"])
```

`search_results` is the return value of `index.query(...)` called with `include_metadata=True`. Because `results_list` is created once and appended to for every keyword, it ends up as one combined list of descriptions, which is later formatted and passed to Claude.